**Getting a packaged add-on to your members**

A contractor hands Marcus, an organization owner at a parks department, a zip file of slash commands for permit staff. He wants to see what it is and make it available.

In Claude for Government, this is a plugin upload in the admin portal:

1. On the **Config** page, open the **Plugins** card.
2. Click **Add plugins** and drop the file.
3. Check the preview, which shows the plugin's name, version, description and any **Runs code** marker, a warning that the plugin can run code on the member's machine.
4. For a skill or a single plugin package, choose its install behavior: **Auto-install** puts it on every member's Claude Desktop, while **Members choose** lets members install it themselves.
5. Click **Add plugin**.

Added plugins are saved at once. Marcus should read the plugin's contents before uploading, marked or not.